# Annotated change request: storage and encryption for EFS

**Scope:** Cloud resources for Enterprise Frontier Safeguards (EFS, beta) on Claude Models on Google Cloud (Anthropic managed).

**Change 1: add a Cloud Storage bucket.**
*Annotation:* EFS can't be used without a bucket of our own. Our organization has none yet, so we create a new one that serves this organization alone. An organization that already had a bucket could keep using it. The bucket is added in the Claude Console at platform.claude.com/data-controls/retention, with **Organization** chosen at the top of the page.

**Change 2: create and register a customer-managed key.**
*Annotation:* This item is optional, and a workspace without it uses an Anthropic-managed key. It needs customer-managed keys turned on for the organization. The key is created in Google Cloud KMS and registered with Anthropic under **Encryption keys** on the same organization-level page. The bucket gets its own key when it's created, and the workspace key must be a different one.

**Change 3: attach the key to the EFS workspace.**
*Annotation:* Registration and attachment are separate steps. Attachment happens when the key is selected under **Encryption key** for the workspace.
*Rollback:* None, because attaching a key is permanent. The approver reads the limitations of customer-managed keys before the workspace is saved or created.

**Record keeping.**
*Annotation:* Cloud Audit Logs won't show the Data retention page edits in this request. It omits changes to storage destinations and to a workspace's storage or key. It also omits changes to a workspace's Anthropic Human Review setting and to the policy for new workspaces. The admin who makes each edit notes the date and value in this request.